An escape room franchise budgets for its puzzle-master scripts as though each script were a single API call. The first invoice is higher than planned, because the scripts are long enough to pause several times and the job retries after network errors.

The generator uses Resumable Messages, a beta Claude API feature (header `resumption-2026-10-08`) that lets one assistant turn continue across requests with a resumption token. The API bills every request that it serves, and retries count. Each resuming request also counts the earlier output as input. A turn can pause many times, so the developer should set a budget for the whole turn and stop at that limit. The Python SDK's automatic resuming takes a limit on resuming requests per turn, and the API bills each of those requests too:

```python
from anthropic import Anthropic, BetaAutoResumeMiddleware

client = Anthropic(middleware=[BetaAutoResumeMiddleware(max_resumes=3)])
```